A training manager wants each Zoom workshop saved as one playable file, with picture and sound lined up. Her developer works on Linux and needs to know how the pieces fit.

The recording bot scenario in the Zoom plugin's Meeting SDK Linux guide, in Anthropic's knowledge-work-plugins repository, aims to record meetings with synchronized audio and video. The bot joins the meeting, calls `StartRawRecording`, and subscribes to both audio and video. The two streams are written separately: YUV420 video goes to `video.yuv` and PCM audio goes to `audio.pcm`. FFmpeg then merges them into `output.mp4` as a post-processing step:

```cpp
system("ffmpeg -video_size 1280x720 -pixel_format yuv420p -f rawvideo -i video.yuv "
       "-f s16le -ar 32000 -ac 1 -i audio.pcm "
       "-c:v libx264 -c:a aac -shortest output.mp4");
```

The `1280x720` size goes with the guide's example, which sets the video resolution to `ZoomSDKResolution_720P`.